Reviewing a colleague's change, Fatima, a DevOps lead at a manufacturer, spots two wrong values in the organization's Claude Code policy and wonders whether the valid rule beside them survived.

```json
{
  "permissions": {
    "deny": ["Read(./.env)"],
    "disableBypassPermissionsMode": 1,
    "defaultMode": 42
  }
}
```

In Claude Code v2.1.282 or later, four blocks in managed settings are repaired field by field instead of being dropped whole: `permissions`, `autoMode`, `worktree`, and `attribution`. An invalid lock inside one of them reads as its restrictive value, so `permissions.disableBypassPermissionsMode` still keeps `bypassPermissions` mode turned off. An invalid `permissions.defaultMode` reads as `default`. The `deny` rule is not lost along with the two bad fields. Fatima can use `claude doctor`, which shows the source and field of each invalid entry, to confirm what needs correcting.